The Zoom Phone `site` scopes cover a phone site itself, according to the granular OAuth scopes reference in the Zoom plugin of Anthropic's knowledge-work-plugins repository. `phone:write:site` is listed for creating a phone site, `phone:read:site` for getting its details, `phone:update:site` for updating those details and `phone:delete:site` for deleting it. Listing phone sites uses a separate name, `phone:read:list_sites`. Every one of these is written with an `:admin` or `:master` suffix, as in:

```
phone:read:list_sites:admin
```